As board secretary for a youth mental health nonprofit, Devon keeps a spreadsheet of every governance document and the date each one comes back before the board. The director has just handed him staff rules on AI tools that Claude wrote, and he assumes he must invent a revisit cycle himself.

He should read the draft first. The nonprofit AI usage policy that Claude produces in Claude Academy's "Generate an AI policy" use case already includes an annual review schedule, so Devon can record a once-a-year review in his spreadsheet. That schedule is only a baseline, because AI changes quickly. The policy should also carry triggers for interim updates: adopting new AI tools, policy violations, changed regulations, or sector guidance. Legal counsel should review the policy against the jurisdiction's requirements before the board adopts it.